"Tell the AI what TO do instead of what NOT to do" is the first of the methods for controlling output format in Anthropic's article "Best practices for prompt engineering for 2026", published November 10, 2025. The advice is to describe the format you want rather than to forbid the one you don't. In the article's example, the instruction "Do not use markdown in your response" is replaced with "Your response should be composed of smoothly flowing prose paragraphs".